Ten minutes before a client walkthrough, consultant Mónica Ferrari wants to confirm that the Zoom Cobrowse setup she delivered is healthy on both the server and the screens.

The Zoom plugin's Cobrowse runbook (anthropics/knowledge-work-plugins) offers three quick checks spanning backend and UI:

1. The backend config endpoint returns the expected credential flags.
2. The customer page shows a single Support PIN, and that PIN comes from the SDK event.
3. The agent page's join uses the same Support PIN and returns an actionable response, not a generic 404.

Mónica can call the config endpoint, open the customer page and count the PINs shown, then join from the agent page with that PIN. Two PINs on the customer page, or a bare 404 on the join, would mean a check has failed.